# The `anthropic_external_key` resource in the Anthropic Terraform provider

The Anthropic Terraform provider, installed from the source address `anthropics/anthropic` and in public beta, includes a resource named `anthropic_external_key`. It manages a CMEK (customer-managed encryption key) external key config belonging to the caller's organization. Each config is scoped to the organization, and workspaces attach to it.

Attachment changes what can be edited. As soon as any workspace references a config, the provider fields become effectively immutable, since the data already encrypted needs that config in order to be decrypted.

One argument is required. `provider_config` carries the identity and auth coordinates of the KMS (key management service) provider, and it has three optional nested attributes: `aws`, `azure` and `gcp`. Three top-level arguments are optional: `display_name`, a human-friendly display name; `geo`; and `user_profile_id`.

Four attributes are read-only: `id`, `attachment`, `created_at` and `updated_at`. The `id` is a tagged ID that begins with `ekey_`, or, on Claude Platform on AWS, the ARN of an AWS KMS key.

The `attachment` attribute has the nested forms `attached` and `unattached`, and it reports whether any workspace encrypts its data with the config. Live workspaces count. Archived workspaces count too, because their data remains encrypted under the config. Deleted workspaces are excluded. The encryption path uses a config only when it is attached, so an `unattached` config is inert and can be deleted.